**Does a typo in a scope name just get skipped?**

*I edited the `scope` field for our local Microsoft 365 connector in Claude Desktop on 3P, and now the whole connector is gone from settings. I assumed a bad scope name would be ignored and only that one permission would be lost.*

It isn't ignored. When the `scope` field of the connector's managed configuration entry contains a scope name that Claude Desktop doesn't recognize, the app rejects the entire entry during configuration parsing, and the connector disappears from settings. Check `main.log` in the Claude Desktop logs directory for the line that names the dropped entry, then correct the scope name. A recognized scope left out of an explicit `scope` list produces a different symptom: tools that need it return a permission error or a Microsoft Graph `403`.